**Q: I'm defining a Claude Managed Agents agent with Anthropic's Terraform provider. For the built-in glob, grep and read tools, it looks like I can only switch them on or off and set how calls get approved. Is that really everything?**

Yes. In the `anthropic_beta_agent` resource of the Anthropic Terraform provider (anthropics/terraform-provider-anthropic), the `glob`, `grep` and `read` entries under `tools.agent_toolset_20260401.configs` each accept exactly two attributes, both optional. The Boolean `enabled` decides whether the tool is available to Claude and overrides the toolset's `default_config`. The nested `permission_policy` controls whether calls to the tool are auto-approved or require confirmation.

```terraform
tools = [{
  agent_toolset_20260401 = {
    configs = [
      { glob = { enabled = true } },
      { grep = { enabled = true } },
      { read = { permission_policy = { always_ask = {} } } },
    ]
  }
}]
```

The provider is in public beta, so breaking changes may require configuration updates.